The interactive explore format became a default output format of the `ant` CLI, Anthropic's command-line tool, in version 1.3.0, released on 2026-04-23. The default came with two conditions. It applied to retrieve and list commands, and it applied when the CLI was connected to a TTY, that is, an interactive terminal.